**Q:** Extending our CMEK key to workspace number two on Claude Platform on AWS. Our policy lists workspaces. Which identifier goes where?

**A:** Before attaching the customer-managed encryption key (CMEK), add the workspace to every list in the AWS KMS key policy. Its compartment ID goes in the `StringEquals` entry, and its workspace ARN goes in each `aws:SourceArn` array:

```json
"Condition": {
  "StringEquals": {
    "kms:EncryptionContext:anthropic:compartment_uuid": ["<COMPARTMENT_UUID_1>", "<COMPARTMENT_UUID_2>"]
  },
  "ArnLike": {
    "aws:SourceArn": [
      "arn:aws:aws-external-anthropic:<REGION>:<AWS_ACCOUNT_ID>:workspace/<WORKSPACE_ID_1>",
      "arn:aws:aws-external-anthropic:<REGION>:<AWS_ACCOUNT_ID>:workspace/<WORKSPACE_ID_2>"
    ]
  }
}
```

The workspace ID in the ARN starts with `wrkspc_` and is not the compartment ID. If you use arrays, update the one in the `kms:DescribeKey` statement too. Keep already-attached workspaces in each list. Attaching can't be undone.